**Q: I figured any Claude model could double-check itself through the advisor tool. Can I put Claude Haiku 4.5 in both roles?**

No. The advisor tool (beta) pairs an executor, the model doing the task, with an advisor that it consults for guidance, and Claude Haiku 4.5 is absent from the advisors that a Haiku 4.5 executor accepts. Pick another model for that role, such as Claude Haiku 5.5 (`claude-haiku-5-5`) or Claude Sonnet 4.6 (`claude-sonnet-4-6`).

In general, an advisor has to be at least as capable as both the executor and Claude Sonnet 4.6. When the two models don't form a valid pair, the Claude API returns a `400 invalid_request_error` that names the pair.